The owner of a small clothing shop is starting a sale on Friday and needs a post to announce it that looks like it belongs to her shop.

Adobe for Creativity, a plugin in the Claude marketplace, lists on-brand content among its uses. The example prompt on its listing describes nearly her situation: "Make an Instagram story for my boutique sale from the design library." The request states three things in a single line: the format (an Instagram story), the occasion (a boutique sale), and where to draw from (the design library).

Design is one of four areas that the plugin covers. Its listing says that it brings together Adobe Creative Cloud tools for images, vectors, design, and video, so her sale announcement falls within its stated scope.